# How to cap span content and switch traces off for a Claude API telemetry destination

A telemetry destination is the OpenTelemetry endpoint to which the Claude API exports an organization's spans. Its `traces` settings look like this in a `TelemetryDestination` object:

```json
"traces": {
  "content_mode": "content",
  "enabled": true,
  "endpoint_url": null,
  "max_content_bytes": 2048
}
```

## 1. Set a size cap

`max_content_bytes` limits how many bytes of content fit in one exported span, where content is model prompts, model responses, tool inputs and tool outputs. The API cuts longer content down to this size before it delivers the span. Use `null` when the API's maximum alone is enough.

## 2. Check the content mode

The cap applies only when `content_mode` is `content`. A `metadata_only` destination retains the number for the time when the mode becomes `content`. An organization with a data-handling restriction, such as under HIPAA, can't choose `content`, and the API exports only metadata for it.

## 3. Turn traces off when needed

Set `traces.enabled` to false so that the destination doesn't receive traces. Its other settings, such as the cap, are kept.

## 4. Read `updated_at` correctly

`updated_at` gives the time of the latest change to the destination's configuration or state. Delivery results recorded in `delivery_health` never alter it. Workspace edits differ by method: an update that changes the workspace list alters the timestamp, but adding or removing a single workspace on the list does not. Any update that sets a header value alters it, including one that resends the existing value.